An accountant's side project asks Claude to export a report from a desktop bookkeeping program. The script sends one request, gets back a request for a picture of the screen, and exits. Nothing gets exported.

What is missing is the agent loop. With the computer use tool on Claude Platform (`computer_toolset_20260801`), Claude does not operate the machine directly. It returns calls to member tools such as `screenshot` and `left_click`, and the application runs them. The loop repeats this cycle:

1. Send the conversation to the Claude API.
2. Find the `tool_use` blocks with `"toolset_name": "computer"` and run them through the action handlers, the functions that perform each action.
3. Send the `tool_result` blocks back to Claude in a `user` message.

The stopping condition is a response in which Claude returns no member tool calls. A fixed count of requests would not tell the script when that point has arrived.